**`rbac_role_not_found` (Claude API)**

`rbac_role_not_found` is an error code in the Claude API's Organization reference, returned with HTTP status 404. Its meaning is that no RBAC Role (RBAC stands for role-based access control) was found with the ID given in the request. The error's `details` field is an `RBACRoleNotFoundErrorDetails` object, which repeats the code:

```
error_code: "rbac_role_not_found"
```